**Where to set `ENABLE_TOOL_SEARCH`**

`ENABLE_TOOL_SEARCH`, the environment variable that governs how Claude Code defers MCP tool definitions through tool search, can be supplied in two places. One is the command line, in front of the `claude` command:

```bash
# Use a custom 5% threshold
ENABLE_TOOL_SEARCH=auto:5 claude

# Disable tool search entirely
ENABLE_TOOL_SEARCH=false claude
```

The other is the `env` field of your settings.json, which accepts the same values. In the first example, tools load upfront while their definitions total under 5% of the context window.